Articles, tasks, field options and the user's profile each appear in the tool names of one legal integration for Claude: `get_article` and `list_articles`, `create_task`, `add_field_option` and `get_my_profile`. A tool called `explain_tool` sits in the same list. These six names belong to LawVu, the Claude marketplace listing for in-house legal teams, and they accompany its matter and contract tools.